Using auto mode safely, packaging a team's knowledge as skills, connecting tools through MCP and getting CLAUDE.md right are the four subjects that one Code with Claude session groups together. Its listing on claude.com presents them as the mechanics that mark the difference between basic use of Claude Code and "real leverage." That San Francisco session is titled "Beyond the basics with Claude Code."